After reading about AI tools over a weekend, the managing partner of a litigation boutique wants to find out whether Claude would suit her firm in particular. She does not know where to look next or whom to write to.

Anthropic's guide "Claude for the legal industry" gives two routes for exploring how Claude fits a firm or a legal department. The first is to visit the legal solutions page, which she can read on her own. The second is to contact the Anthropic account team, and the guide gives the address for that as sales@anthropic.com. The same two routes are offered to in-house legal departments, so a head of legal at a company with the same question would also go to the legal solutions page or email the account team.